**Setting up custom roles in Claude Enterprise, and I'd like the same fixed effort level on all of them. Every model has the same levels, right?**

They don't. Available effort levels differ depending on the model, and some models don't support effort level settings at all, so the choices depend on each role's default model.

The effort level dropdown in a custom role's Models tab gives you two kinds of option. "Use Anthropic's recommended default effort" applies Anthropic's recommended level for the default model and updates automatically when recommendations change. The alternative is to choose a specific level from the list for that model. Pick the first if you want the role to track Anthropic's recommendation, and the second if you want to name the level yourself.